**Policy enforcement and risk scoring for Claude usage**

Continuous audit trails, automated compliance reports and enforcement of policies across Claude usage are the offering of Airia's integration with the Claude Compliance API. A team more interested in finding its write-capable connectors, autonomous automations and sensitive-data exposure can get them in an inventory of AI resources scored by risk. Alignmt AI builds that inventory from Compliance API activity.